# Questions and answers about Claude Code settings in the cloud

**Why does Claude Code behave differently at claude.ai/code than in my terminal?**
The two run in different places. Your terminal session uses the settings files on your computer. A cloud session runs on a separate machine, inside a cloud environment, starting from a fresh clone of the repository, and it picks up only some of the settings files that a local session reads.

**What happens if I type `/config` in the browser?**
At claude.ai/code, the `/config` command brings up **Settings > Code**.

**My project contains just one repository. Will its cloud threads run the hooks I committed?**
No. For a cloud thread in a project, the permission rules, hooks, and `env` values in a repository's `.claude/settings.json` (the shared project settings file) all go unapplied. That holds for a project with one repository as much as for a project with many.

**We run a self-hosted environment. Can it pick up a managed settings file?**
It can. Managed settings are the ones an organization deploys, and a self-hosted environment also reads the managed settings file in its runner image. The rules Claude Code uses to combine managed sources determine when that file applies.

**Does the same go for the managed file on my laptop?**
It does not. A `managed-settings.json` file or MDM profile on your own device stays out of cloud sessions, while your organization's server-managed settings reach the cloud sessions whose surfaces they cover.